**Six minutes, or no limit at all**

Sandbox code on self-hosted Claude Managed Agents can outlast the deletion of its Kubernetes pod. How long depends on the node: as much as 6 minutes where the node is `Ready`, and an unbounded time where it isn't. You recognize such a pod by its `Terminating` status. Repeating the delete is unreliable as a way to speed things up, and adding `--force` hides the pod while its code can go on running.